A help desk technician at an insurance broker is setting up Claude Desktop with Claude Platform on AWS. She typed the workspace details by hand, clicked **Test connection**, and got an error instead of a pass.

Each symptom points to a field. HTTP 400 means she should confirm that the **Workspace ID**, which starts with `wrkspc_`, is complete. HTTP 401 calls for two checks: that the key is current, and that **Workspace region** holds the workspace's own region. If the test reports that the host isn't found, she checks the spelling of the region, such as `us-west-2`. The workspace's ID and region appear in the AWS Console under **Claude Platform on AWS > Workspaces**, so she can compare her entries against them and test again.